Live match alerts in a cricket scores app broke on a Saturday, and the team traced the problem to a support script that had replaced the key used to sign callbacks. The script's AWS IAM role denied `aws-external-anthropic:Create*`, `Update*` and `Delete*`, so everyone had assumed it could change nothing.

On Claude Platform on AWS, regenerating a webhook's signing secret has its own IAM action, `RotateWebhookSecret`, which authorizes this route:

```text
POST /v1/webhooks/{id}/regenerate_signing_secret
```

The name starts with `Rotate`, so none of those three wildcards matches it, and a policy that denies only those patterns still allows rotation. To stop the script from doing this again, the team adds `aws-external-anthropic:RotateWebhookSecret` to the role's deny statement. Any role that is meant to rotate secrets needs that same action allowed.